Before a release, the lead developer of a wedding seating-chart planner reviews old request code. The planner runs on Claude Opus 4.6, with a second path on Claude Sonnet 4.6, and both paths cap the model's reasoning at a fixed number of tokens. She wants to know whether that cap is still the right approach.

On these two models the cap, `budget_tokens`, is deprecated but not removed. The mode to use on both Claude Opus 4.6 and Claude Sonnet 4.6 is adaptive thinking, set in the Messages API body with no budget:

```json
"thinking": {"type": "adaptive"}
```

Making the change now also prepares the planner for an upgrade. Claude Opus 4.7 and later, Claude Sonnet 5 and later, and Claude Fable / Mythos 5/5.1/5.2 have dropped `budget_tokens` entirely and answer it with a 400.